# The Airtable Connector for Claude: An Overview

The Airtable connector is an entry in the Claude marketplace on claude.com, where it carries the tagline "Bring your structured data to Claude". Its purpose is to bring operational data and context from Airtable into the flow of a Claude conversation, so that information kept in Airtable is available at the point where a person is talking with Claude.

## What a user can do

The marketplace listing names three activities, all carried out through conversation. A user can ask questions about the data held in Airtable, can create and update records, and can analyze the data. The first and third activities draw information out of Airtable, while the second writes information into it, so the connection runs in both directions. The listing adds that quick updates to Airtable can be made without leaving the chat.

## When it is meant to be used

The product is also called Airtable for Claude, and the listing gives its own view of where it fits: it is "ideal anytime you need quick access to structured internal data to inform your conversation." That statement is the listing's claim. Its wording matches the tagline in stressing structured data, and it adds two further points, namely that the data is internal and that the access is meant to be quick.